A browser-based writing assistant lets users choose any Claude model, and it shows a "check the internet" button. The developer keeps a hand-edited list of models for which the button should appear, and the list goes out of date whenever the menu changes.

The Models API on Claude Platform can replace the list. It exposes a capability value that says whether a model accepts the web search tool, the tool that gives Claude real-time web content with cited sources. The value to read is:

```
capabilities.server_tools.web_search.supported
```

Reading it lets the app decide before any Messages API request goes out. If the value shows that the chosen model accepts web search, the app displays the button and adds the tool to `tools`, for example `{"type": "web_search_20250305", "name": "web_search"}`. Otherwise the button stays hidden and the tool is left out.